**Right account, right app, still `403`**

It's possible to call the Linked billing status check (`GET /v1/user_profiles/{id}`) or the unlink endpoint (`POST /v1/user_profiles/{id}/unlink`) as the app's own operator service account, with the matching client ID in `oauth_app_id`, and be refused with `403` anyway. In the Claude Platform OAuth beta, that status covers more than a mismatched caller. Look at the kind of token in use: both calls reject an operator service account token that is limited to one session.